Evaluating a classifier built on Claude means answering several distinct questions. How many of its positive calls were correct? How many of the real positives did it catch? How many negatives did it properly reject, and how often did it flag one by mistake? Each answer deserves its own reported number, shown together with overall accuracy. In order, those numbers are precision and recall (both on the positives), specificity (on the negatives), and the false-positive rate.